**Picking OpenTelemetry crate versions for the Anthropic Rust SDK**

Version 0.33 is the one to choose for `opentelemetry`, `opentelemetry_sdk` and `opentelemetry-stdout` in this Rust tracing setup:

```bash
cargo add opentelemetry@0.33 opentelemetry_sdk@0.33 opentelemetry-stdout@0.33
```

The number comes from a matching rule in the Anthropic Rust SDK: the crate version must equal the version written in the name of the Cargo feature enabled on `anthropic`. Here that feature is `opentelemetry-0_33`, turned on with `cargo add anthropic --features opentelemetry-0_33`.